**Delete Bundle Credential (Claude Tag API, beta)**

Delete Bundle Credential removes a credential from a Claude Tag Bundle together with the access to hosts that the credential gave.

```
DELETE /v1/organizations/claude_tag/bundles/{bundle_id}/credentials/{credential_id}
```

Claude Tag stops sending the credential within about a minute. Two warnings apply to this beta endpoint. A deletion cannot be undone, and the secret is not revoked at the service it belongs to.